Scoping a customer-managed encryption key (CMEK) to an Anthropic Workspace's encryption compartment takes no reference in the key configuration on GCP or Azure, because Anthropic enforces the binding there automatically. AWS KMS is different: for a key that isn't bound to a user profile, the key-policy condition has to reference the compartment's identifier. In the Anthropic Terraform provider, that identifier is available as the read-only `compartment_id` attribute of the `anthropic_beta_workspace` resource.